**Reference sheet: tools in the Lattice plugin for Claude**

The Claude marketplace listing for the Lattice plugin names 20 tools. Their names refer to employees and departments, reviews, updates, feedback, goals, grow competencies and one-on-ones. The listing presents them as a single list of names; this sheet sorts them into four groups by the subject each name mentions.

*People and organization (5 tools)*

- `whoami`
- `find-employees`
- `find-reports`
- `find-ancestors`
- `list-departments`

*Reviews (8 tools)*

- `get-draft-reviews`
- `submit-review`
- `find-reviews`
- `get-review-cycles`
- `get-review-context-for-reviewee`
- `get-review-packet-for-reviewee`
- `save-draft-review`
- `validate-draft-review`

*Updates (3 tools)*

- `list-updates-for-employee`
- `get-current-update-draft`
- `save-draft-update`

*Feedback, goals, grow competencies and one-on-ones (4 tools)*

- `find-feedback`
- `list-goals-for-employees`
- `list-grow-competencies-for-employees`
- `find-one-on-ones`

Reviews form the largest group, with eight of the 20 tools. The four groups add up as 5 + 8 + 3 + 4 = 20.

Most names begin with a verb. Six start with `find`, five with `get` and four with `list`. Two start with `save`, one for a draft review and one for a draft update, while `submit` and `validate` each appear once, both among the review tools. The remaining tool, `whoami`, is the only name without a hyphen.

One spelling detail is easy to miss: `list-updates-for-employee` ends in the singular, whereas `list-goals-for-employees` and `list-grow-competencies-for-employees` end in the plural.